**When the reply to a follow-up makes no sense**

Suppose an application asks "What's 1+1?", gets an answer, then sends "And 3 more?" and receives a reply unrelated to adding 3 to 2. That outcome is expected if the second request carried only the follow-up. Claude still attempts an answer, but it is working without the previous question and response. The cause is missing context: Amazon Bedrock and Claude store no messages, so a follow-up sent alone is treated as an isolated message.